Kofi, a bootcamp graduate listing his first MCP server, typed the same string into every name-like field of his listing file. A reviewer on his pull request pointed out that one of those fields should hold something else.

The reviewer is right. In an MCP Registry `server.json` (the registry is in preview), the top-level `name` is the server name, such as `io.github.username/email-integration-mcp`. The `identifier` inside a `packages` entry is a different thing: for npm, it is the npm package name, the same value found under `name` in `package.json`. A correct npm entry reads:

```json
{
  "registryType": "npm",
  "identifier": "@username/email-integration-mcp",
  "version": "1.0.0",
  "transport": {
    "type": "stdio"
  }
}
```

So Kofi keeps the `io.github.username/...` form for the server `name` and puts the scoped `@username/...` package name in `identifier`.